**Where unnamed plugin activity is counted**

A client sometimes reports plugin activity without saying which plugin was involved. The Claude API's Get Plugin Usage endpoint, `GET /v1/organizations/analytics/plugins`, pools all such activity into one row, whichever surface it came from. A plugin built by the organization itself may therefore have some usage under its own name and some in the pooled row. That pooled row has the `plugin_name` value `third-party`, which should be read as a bucket rather than as a plugin.